While tracking down why Claude Desktop refused a machine's SSH host key, a game developer reruns her `ssh` command with `-v -S none` added. One `Server host key:` fingerprint in the output doesn't match the fingerprint of the machine that it belongs to.

When a fingerprint doesn't match, or can't be checked, she shouldn't connect again, and she should remove the saved key. Under the `Host '<name>' is known` line, the line `Found key in <file>:<line>` names the file that contains it. With that name and file, she runs:

```bash
ssh-keygen -R "<name>" -f <file>
```

If she keeps host keys in more than one file, she removes the key from each. If she can't change one of the files, she tells whoever manages her computer.